Bruno leads a small game studio where two senior developers already review every change. He wants Claude to help when someone asks in a comment, but he does not want extra reviews on pull requests. His colleague Ana, setting up another repository, has five minutes before a meeting and only wants the first step done.

The Claude Code command `/install-github-app`, which sets up the Claude Code GitHub Action, handles both cases. After the Claude GitHub App is installed, Bruno selects **Set up GitHub Actions workflows**. The list offers an `@claude` mentions workflow and a pull request review workflow, and either one can be deselected, so he deselects the review workflow. Ana declines the workflow setup instead. That leaves only the Claude GitHub App installed, and she can run `/install-github-app` again later to add the workflows.